**Q: Skill or subagent: what's the deciding test?**

Ask whether you are teaching expertise or handing off work. In "Skills explained" (March 5, 2026), Anthropic recommends Skills, which are folders of instructions, scripts and resources that Claude loads when relevant, for teaching expertise that any agent can apply. It recommends subagents when you need independent task execution with specific tool permissions and context isolation. Subagents, available in Claude Code and the Claude Agent SDK, have their own context windows and return results to the main agent. A data analysis method that several agents should share fits a Skill. A code reviewer that works separately, with Read, Grep and Glob tools but not Write or Edit, fits a subagent.